While planning a document server, a contractor named Yuki comes across an old discussion about giving the Model Context Protocol (MCP) its own set of file methods. She considers structuring her server around that idea in case it becomes the standard.

The discussion is SEP-1708, MCP Client-Brokered Filesystem Access, a proposal for a `files/*` method family standing beside Resources. It closed on 23 January 2026.

The MCP Filesystems Working Group is taking a different route. Its charter puts a parallel `files/*` primitive out of scope, and the group broadens the existing Resources primitive instead. Resources address content by URI, including under the `file://` scheme for resources that behave like a filesystem. Yuki's server lines up with the group's direction if it exposes her documents as Resources, since that is where the planned listing, search, read and write work applies.